Suppose a text file on disk needs to reach the Claude Files API from a Go program. The program opens it with `os.Open`, schedules `Close` with `defer`, and labels the handle with a filename and the `text/plain` content type using `anthropic.File`. With the Anthropic Go SDK at 1.65.0 or above, and without a beta header, the final step is a call to `client.Files.Upload`.

```go
f, _ := os.Open("./upload_me.txt")
defer f.Close()

meta, err := client.Files.Upload(ctx, anthropic.FileUploadParams{
    File: anthropic.File(f, "upload_me.txt", "text/plain"),
})
```